**Q: I think I heard TestDino can review the Playwright test code itself, and isn't limited to reporting on runs. Did I get that right?**

You did. Audits are one of the capabilities TestDino lists for its plugin: an AI coding agent connected to TestDino can run the TestDino audit flow on Playwright test code. The request is made in natural language, and TestDino's example prompt for it is:

```text
Run a TestDino audit on this Playwright spec
```

The audit's subject is the Playwright test code. TestDino lists it separately from test run analysis, which lists runs and reviews failures, and from test case debugging, which inspects details, historical failures, retries and artifacts.